**Dropping the prefilled opening when adding a schema**

A developer who writes the first characters of Claude's reply, such as an opening brace, has to remove that text when moving the request to schema-constrained JSON. The schema sent in `output_config.format` sets the format of the response, and the Claude API doesn't allow a prefilled response in such a request. The rule is the incompatibility between JSON outputs and message prefilling.